**I figured Enterprise Frontier Safeguards on Amazon Bedrock would start like any other link: paste the AWS account ID into Anthropic's Verification Portal. Correct?**

Not for that case. To get Enterprise Frontier Safeguards (EFS) or zero data retention (ZDR) on Amazon Bedrock, you start the link from AWS. EFS on Amazon Bedrock and ZDR for your end customers each have their own setup steps, and for ZDR for your company's own use you ask your Anthropic account team how to start.

You do have the right unit, though. A linked cloud account is one that you've proved you administer so that Anthropic programs can apply there. On AWS that is an AWS account, the kind of link that covers both Amazon Bedrock and Claude Platform on AWS.